**Maintaining a policy skill**

A policy skill in Claude Code, meaning a `SKILL.md` folder that encodes an organizational rule, has to change when its policy changes. The policy owner, the named person responsible for the rule, signs off on each change and reviews skill changes like code. There is also a record of use, because skill invocations are logged in session traces.